**Organization settings that rule out the pull request agents**

Three organization settings each block access to Anthropic's GitHub pull request agents: Zero Data Retention turned on, the HIPAA configuration in effect, and customer-managed encryption keys. Any one of them is enough, even on a Team or Enterprise plan. The affected agents are Code Review, PR Steward, and Claude Approvals, together known as Claude Ship. An organization clear of all three settings may still run into further limits, because Claude Approvals carries restrictions of its own.